To ask questions about a PDF already stored in the Claude Files API, a Java program includes a reference to that file in its message. The reference fails once the file has expired, so a file uploaded with an expiry must be used before that time. In the Claude Java SDK (2.56.0 or later for calls with no beta header), the reference is a document block, `DocumentBlockParam`, whose `.fileSource(...)` receives the file's ID.

```java
// meta is the FileMetadata returned by client.files().upload(...)
DocumentBlockParam doc = DocumentBlockParam.builder()
    .fileSource(meta.id())
    .build();
```